**Conversation loop for tool use (Claude API)**

A conversation loop is the piece of application code that handles multi-turn tool use with the Claude API, where Claude may request several tools in a row for one question. The loop sends the conversation to Claude and checks the response. If the response does not ask for a tool, it is the final answer and the loop ends. If it does ask for a tool, the application runs that tool, passes the result back, and goes around again.